**Claude Desktop configuration precedence on Windows**

Claude Desktop on Windows has three configuration sources, listed here from highest precedence to lowest:

1. Machine policy: `HKLM\SOFTWARE\Policies\Claude`
2. User policy: `HKCU\SOFTWARE\Policies\Claude`
3. Local user configuration: `%LOCALAPPDATA%\Claude-3p\configLibrary\`

The two registry policy paths are written by a Group Policy Object or an Intune configuration profile. The registry hives aren't merged, so user policy is ignored when machine policy is present.